Windsor.ai for Paid Media, a plugin in the Claude marketplace for managing and reporting on ad campaigns, has 19 tools on its listing. Four have destination in their names: `get_destinations`, `get_destination_setup_info`, `get_destination_tasks` and `create_destination_task`. The list also contains `get_current_user`, `get_subscription_url`, `get_windsor_login_url` and `contact_windsor`.